**I listed GitHub under `mcp_servers` on my Claude Managed Agent. Is that the whole declaration, or is something else expected?**

One more piece belongs in `client.beta.agents.create`: a `tools` entry of type `mcp_toolset` whose `mcp_server_name` matches the server's `name`. GitHub MCP tools come from the two declarations together. In Python:

```python
agent = client.beta.agents.create(
    name="GitHub Agent",
    model="claude-opus-5-6",
    mcp_servers=[{
        "type": "url",
        "name": "github",
        "url": "https://api.githubcopilot.com/mcp/",
    }],
    tools=[{"type": "mcp_toolset", "mcp_server_name": "github"}],
)
```

Keep credentials out of the agent definition. The GitHub MCP OAuth credential lives in a vault and reaches the agent through the session's `vault_ids`. If the environment uses `limited` networking, set `allow_mcp_servers: true` or add the server's domain to `allowed_hosts`; otherwise session creation fails with a 400.